**Finding the 2025 brackets and the document layouts**

Anyone looking for how a quarterly summary or a 1099 package is structured will find both in `reference/output-formats.md`. Questions about the numbers go elsewhere: missed quarters, year-to-date (YTD) versus annualized treatment, the self-employment (SE) tax walkthrough, the bracket table for 2025 and the rest of the tax math are in `reference/calculation-assumptions.md`. Both files ship with tax-season-organizer, the tax prep skill in Anthropic's small-business plugin.